**`status_code` on Cowork's `api_error` event**

`status_code` reports the HTTP status code of a failed API request to Claude. It belongs to `api_error`, the event that Cowork's OpenTelemetry export logs when such a request fails, on Team and Enterprise plans. The value is a string rather than a number. For errors that aren't HTTP errors, the value is `"undefined"`. The error message itself is in the same event's `error` attribute.